**Running an upload tool when there is nothing to send**

A tool on a Claude connector runs right away, with no upload request, when no file in the call needs an upload target. One such case is a file with a `size` of 0, which never gets a target in the experimental MCP extension `io.modelcontextprotocol/files`. The digest check still applies to that empty file: if `digest` is required by the schema and fails to match, the server's answer is a result marked `isError: true`.